**`totalTokens` and `usage` in the Claude Code `Agent` response**

`totalTokens` and `usage` are fields of the `tool_response` that a PostToolUse hook receives when a foreground `Agent` (subagent) call completes. `totalTokens` combines input, output, and cache tokens. `usage` breaks tokens down into `input_tokens`, `output_tokens`, `cache_creation_input_tokens`, and `cache_read_input_tokens`. Both describe only the subagent's final API request and are not totals for the run. For token and cost rollups across subagents, use Claude Code's token and cost counters filtered to `query_source` `"subagent"`.

```json
"totalTokens": 12450,
"usage": {"input_tokens": 8320, ...}
```